Priya builds a greenhouse assistant with the Claude Agent SDK. Its custom tool only reads a humidity sensor, and she has been noting that in a code comment. She wants to declare the behavior on the tool itself.

Tool annotations fit. They are optional metadata describing how a custom tool behaves, and every hint field is a Boolean. In Python, she passes them through the `annotations` keyword argument of the `@tool` decorator, using `ToolAnnotations` imported from `claude_agent_sdk`:

```python
from claude_agent_sdk import tool, ToolAnnotations


@tool(
    "get_humidity",
    "Get the current greenhouse humidity",
    {"zone": str},
    annotations=ToolAnnotations(readOnlyHint=True),
)
async def get_humidity(args):
    return {"content": [{"type": "text", "text": "..."}]}
```

A teammate working in TypeScript passes the same metadata as the fifth argument of the `tool()` helper, after the name, description, schema and handler: `{ annotations: { readOnlyHint: true } }`. Annotations describe the handler without enforcing anything, so Priya keeps them accurate.